Three things must be covered when a trial declares how it will be run under the NIH/FDA template: compliance with its own protocol, with ICH GCP (International Conference on Harmonisation Good Clinical Practice), and with whichever state, local and federal regulatory requirements apply. The instruction to the author reads "Select one of the two statements below". This declaration is the Statement of Compliance, found in the template that ships with the clinical-trial-protocol skill in Anthropic's `anthropics/healthcare` repository.